**Q: Minimum bar for secure product defaults, according to Anthropic?**

Anthropic points to CISA's pledge commitments. Its article "Preparing your security program for AI-accelerated offense" recommends adopting Secure by Design practices and calls those commitments "a reasonable minimum bar." The article lists three of them: multi-factor authentication by default, no default passwords, and transparent vulnerability reporting. The advice appears under the recommendation "Find bugs before you ship them," alongside static analysis, automated penetration testing, a secured build pipeline and memory-safe languages for new code.